On Claude Platform, effort governs the number of tokens that Claude puts into a response. A Messages API request carries it as `output_config={"effort": ...}`, with a level such as `low` or `high`. Every Claude model has its own calibration for this setting, so a level name does not guarantee identical behavior from one model to the next. A value of `medium` that was chosen for claude-sonnet-5 should therefore be measured again before it is reused on claude-opus-5-6.